An agent's file tools are only one way into its persistent memory. With Claude Managed Agents, the text files that survive between sessions live in a memory store (public beta), and a developer's own backend can act on them too. A team might inspect what was saved in a review step, fix an entry that turned out to be wrong, or load reference text out-of-band. In the Python SDK, all three tasks go through the methods of `client.beta.memory_stores.memories`, including `list`, `retrieve`, `create` and `update`. Credentials, API keys and tokens must never be written there, because later sessions that mount the store receive memories verbatim.